`%2e%2e%2f` is URL-encoded traversal, one of four escape forms that a handler for the Claude API's text editor tool (`text_editor_20250728`) has to reject. The others are `..`, symlinks and absolute paths outside the project root. The language's built-in path utilities do the checking, as in this Python example:

```python
from pathlib import Path

resolved = (root / path).resolve()
inside_root = resolved.is_relative_to(root)
```

Here `root` is the already resolved project directory and `path` is the value that Claude supplied. Encoded sequences also need to be rejected, and the raw `path` is never handed directly to `open()`, `writeFile` or `unlink`.